**Precedent multiples versus trading comps, per the initiating-coverage skill**

The initiating-coverage skill, in the equity-research plugin of Anthropic's anthropics/financial-services repository, includes a valuation-methodologies reference that compares two kinds of valuation multiple. Precedent transaction multiples come from prices paid for similar companies in M&A deals, while trading comps multiples come from how similar companies are valued in the public markets. According to the reference, the precedent multiples are typically higher, because they include a control premium. It lists this point first among the considerations for applying precedent multiples to a target company.